Most of Ravi's customer support team lives in Slack all day. When someone wants AI help, they copy a thread into another window, wait for an answer and paste it back, and the rest of the team never sees how it was produced. Ravi would like Claude to be present where the conversations already happen.

Claude Tag fits, because it brings Claude into a team's Slack workspace. To learn to use it well, Ravi and his colleagues can take Claude Academy's course "Introduction to Claude Tag", which has 11 lessons and 1 quiz and takes 2.5 hours. It teaches where to hand Claude Tag work, how to steer and correct it, and the habits that help a person and a team get more from it over time. The course is listed at academy.claude.com/all.